A platform engineer at a game studio has noticed that risky actions in Claude Desktop's Auto mode still get reviewed even when the model provider gives no review. The studio runs Claude Desktop on 3P through Amazon Bedrock Mantle, and the engineer wonders whether this can be counted on indefinitely.

It cannot. The fallback comes from Claude Code, which runs Claude Desktop's sessions and includes a built-in safety check that reviews actions when the provider doesn't. That built-in check ends on February 16, 2027, at 10 AM Pacific Time (18:00 UTC). The date applies to all organizations.

The engineer should put that date in the planning calendar and, before it arrives, confirm that the provider reviews actions for every model that users can select and update Claude Desktop to 19.9903.1 or later on every device.